**Which stop reason follows an interrupt?**

Interrupting the agent leaves the thread idle with `end_turn`. So does an agent that is waiting, has read everything, and has no open script. A thread stuck for want of your answer, with no other work able to proceed, reports `requires_action` instead, and the calls that need you at that moment are all listed in `stop_reason.event_ids`. These are the idle rules for Claude Managed Agents sessions that use async tools (beta).